Indexing lag in the Compliance API Activity Feed is usually 1 minute, but it does not bound Security posture activities (`org_security_control_attestation_updated`). Any of them can become queryable later than that, with a `created_at` already in the past. An integration that requests only newer activities, from a cursor or an advancing `created_at.gte`, never sees such an activity, even when it reads the entire feed. The remedy is two overlapping reads: the last 4 hours on every run, and the last 15 days once a day. Both must deduplicate on `id`.